**Must every `running` result eventually get a final result?**

*Experienced with ordinary tool use, new to async tools on the Claude Messages API. I figure a call that I answered with `status: "running"` is a promise that the API enforces.*

The API doesn't enforce it: it never requires an async call to end. Your application may stop working on a conversation mid-call, for example because the user cancelled or the process is shutting down.

The responsibility falls to you instead. If the conversation might be sent again and you can't deliver the call's real outcome anymore, end the call yourself with a `failed` result. Skip that, and the latest result still says `running`, which can leave Claude waiting for a result that won't come.